**Complete blocks, incomplete response**

Every block in `content` can be whole while the response as a whole is still cut short. This happens in the Claude Messages API when the API ends a request at or before its server timeout and returns only the complete blocks. Handle the result as truncated. The stop reason that marks it is `server_timeout`, and a request that doesn't enable the Resumable Messages beta never gets this value.